Mariam runs two Claude Code sessions on her laptop, one building a checkout page and one building the payment service behind it. The first session told the second about a renamed field, yet the second kept using the old name, and this line appeared:

```text
Cross-session message was dropped at the recipient session's inbox (recipient: uds:/tmp/cc-socks/13605.sock) and not delivered — its queue of undelivered peer messages was full. Claude was told not to resend right away.
```

A cross-session message is one that Claude sends to another of your sessions, here on the same machine. The line means the receiving session's inbox discarded it before Claude in that session read it. The address in parentheses identifies the recipient, and a reason follows the dash only when the recipient supplied one. A single line may cover several messages, opening in the plural, as in `Cross-session messages (12) were dropped`. Senders get this report from v2.1.238 onward.